`top_k`, `top_p` and `temperature` are three request fields to delete when Messages API code migrates to Claude Haiku 5.5, whichever earlier Haiku model it starts from. All three are sampling parameters. With them omitted, prompting is the way to guide how Claude Haiku 5.5 behaves. A request free of them can be as small as this:

```json
{
  "model": "claude-haiku-5-5",
  "max_tokens": 16000,
  "messages": [{ "role": "user", "content": "..." }]
}
```